403 Forbidden from the Compliance API is not retryable as is. The usual fix is on the key side: create a key that carries the missing scope, or use the right type of key, then resend. One further cause applies to project deletes and file deletes, where a 403 can also mean that the organization's settings refused the delete.